Ingrid, an events assistant at a verified nonprofit, asks Claude for the first time, "Can I use Claude for this?" Claude replies by asking where the organization's AI use policy lives. That is how the AI use policy lookup skill in the Claude for Nonprofits plugin starts. She points Claude at the document through a connector or drops it into the chat. If memory is on, Claude remembers it for next time.

This works because the signed policy was saved where staff can already reach it, such as a shared Drive folder or the intranet. The plugin also needs Skills and Cowork turned on for the organization. An Owner can spare staff the first step by naming the policy's location under Organization settings > Organization and access > Organization instructions.